**When a session is reloaded from our database days later, we rebuild the system prompt and tool list from current config. Any problem with Claude Opus 5.6?**

There is one if the rebuilt values differ from the originals. The Claude API treats a resumed conversation as simply the next request. On models with preserved thinking, Claude Opus 5.6 among them, `system`, `tools`, and the earlier `messages` need the same values they had before the pause. A difference can invalidate the thinking after it, in which case the request fails the prefix check and can come back as a 400 error.

Persist what you sent and what you received, then replay exactly that. For assistant turns, this means each response's whole `content` array in order, thinking blocks with empty text included.